Claude, Anthropic's AI assistant, is designed to be steerable and collaborative, which means that it takes direction on its personality, tone and behavior. This matters for writing. Someone drafting a social media post, a professional email or a complex report can iterate with Claude on the structure and clarity of the text, continuing until that person's own voice comes through clearly.